**Q: My `view` handler for Claude's text editor tool opens whatever path it receives as a file. It crashed today on `src/`. I was sure `view` was for files only.**

`view` covers both cases. Claude's text editor tool (`str_replace_based_edit_tool`) uses one command for reading files and for listing directories, and only the `path` differs. This input asks for a file's contents:

```json
{"command": "view", "path": "primes.py"}
```

This one asks what a directory contains:

```json
{"command": "view", "path": "src/"}
```

Since your application carries out the command, it has to check what the path refers to. Read the contents for a file, list the entries for a directory, and send either result back in a `tool_result` block. The optional `view_range` parameter, which selects lines, applies just to the file case.